**Three example classes in the Zoom plugin's WebSocket guide, compared**

The WebSocket connection guide in the Zoom plugin of Anthropic's knowledge-work-plugins repository uses a separate JavaScript class for each of three problems: token expiry, connection timeout and dropped sockets.

| Class | Problem | Approach |
|---|---|---|
| `ZoomWebSocketClient` | Token expiry | `refreshTokenIfNeeded()` |
| `WebSocketManager` | Timeout | `ws.ping()` every 30 seconds while the socket is open |
| `ReconnectingWebSocket` | Disconnects | Exponential backoff with jitter |

The first and third classes treat tokens differently. `ZoomWebSocketClient` asks for a new token only when it has none or is within 5 minutes of expiry; it then saves the new expiry time and, if a socket exists, closes it and reconnects. `ReconnectingWebSocket` fetches a fresh token on every `connect()` call. Both use the same helper, `getAccessToken`, which POSTs `grant_type=account_credentials` and `account_id` to `https://zoom.us/oauth/token` as `application/x-www-form-urlencoded`, with base64-encoded `clientId:clientSecret` in an `Authorization: Basic` header.

`WebSocketManager` answers a limit with no fixed value: the guide says the connection timeout varies, so clients should implement keep-alive. Message size is also left without a number, and the guide points to the Zoom docs for current limits.

`ReconnectingWebSocket` schedules a retry when the socket closes or when the connection attempt throws, while its `error` handler merely logs. The wait is the smaller of `maxDelay` (30 seconds) and `baseDelay` (1 second) times 2 to the power of the attempt count, plus jitter, a random addition of up to 1000 ms. It gives up after 10 attempts, and a successful `open` resets the counter to 0.